**What the endpoint shows for an attested control**

An accepted risk recorded in a Compliance API attestation activity as `accepted_risk` corresponds to either of two values in the Security posture endpoint response: `attested_accepted_risk` or `failed_check_accepted_risk`. A control attested as `completed` corresponds to one value, `attested_completed`. For an attestation as Failed, written `control_failed`, nothing in the response pairs. These correspondences hold while the attestation is in effect, and they link the `status` field of the activity to the `status` field of the response entry.